**Q: My assumption is that Advantage Solutions had done nothing with AI before its Claude rollout in 2026. Is that right?**

No. Going into 2026, Advantage Solutions already had AI experiments running in pockets across the company, but they had no central owner. One demo business unit had automated 90% of its scheduling for thousands of daily shifts, while most teams were still experimenting independently.

Anthropic's case study describes the cost of that situation as diffuse. Advantage Solutions, a retail services provider in North America, manages roughly 70 million labor hours a year across frontline operations such as in-store product demonstrations, retail merchandising routes and overnight shelf restocking. Tasks taking 20 or 30 minutes per event manager per shift, multiplied across thousands of locations, added up to hours that could have gone to training, retention and customer-facing work.